**Q: What's the likeliest way AI agents go wrong inside a typical company?**

For many organizations, it is a data leak, according to Jason Clinton, Anthropic's Deputy CISO. His CISO's guide to agentic AI identifies the most likely threat vector for agentic systems as "a data leak enabled by connecting disparate systems through personal agents with insufficient oversight." Two conditions combine in that description: separate systems get linked through an employee's personal agent, and the oversight of that link is inadequate. Clinton says this holds for many organizations, not for all of them. He lists prompt injection as another concern and adds that many more concerns exist beyond those two examples.